Grace administers Claude Enterprise for a construction company. The operations team has given her an address and a token, and asked her to make activity from Claude in Excel and Outlook show up in their observability platform. She does not know which screen to open.

She needs the custom OpenTelemetry collector settings for Claude for M365, the Claude add-ins for Excel, PowerPoint, Word, and Outlook. In a Claude Enterprise organization, an organization administrator sets them in the Claude admin console under Organization settings, Data and privacy, Monitoring, Office Agents. There are three:

- `otlp_endpoint`: the collector's base URL, to which the add-in appends `/v1/traces`.
- `otlp_protocol`: required, either `http/json` or `http/protobuf`. The add-in sends OTLP/JSON with either choice unless Anthropic has turned on Protobuf export for the organization.
- `otlp_headers`: optional authentication headers in OpenTelemetry `key1=value1,key2=value2` format.